# Glossary: the vocabulary of customer-managed encryption keys

These terms describe customer-managed encryption keys (CMEK), the Anthropic feature that puts a key you control in charge of the keys protecting your stored data.

**Data key.** A key that Anthropic uses to encrypt and decrypt your stored data. Data keys are the items that cross between Anthropic and your cloud. The stored data itself stays at Anthropic and is never sent to your key management service.

**Key management service (KMS).** The cloud service that hosts your key and answers Anthropic's requests to use it.

**Wrap and unwrap.** To wrap a data key is to encrypt it with your key, and unwrapping reverses that step. Anthropic asks your KMS for one of these operations in order to write or read data. Each request is a round trip to the KMS, which can add a little latency to writes and reads of stored data.

**Envelope encryption.** The two-layer arrangement that CMEK uses. In the inner layer, data keys encrypt the data. In the outer layer, your key encrypts the data keys. Your key is therefore never applied directly to a chat, a file, or a session.

**Compartment ID.** A UUID that Anthropic gives each workspace for encryption. An AWS KMS key policy that names workspaces refers to them by this value.

**Workspace ID.** A separate identifier that starts with `wrkspc_`. It belongs to the same workspace as the compartment ID, but the two are different values, and the compartment ID is the one an AWS KMS key policy uses to name a workspace.